# Briefing: The Overhead of Multi-Agent Architectures

**Subject:** costs reported by Anthropic in "Building multi-agent systems: When and how to use them", dated January 23, 2026. A multi-agent system here means several LLM instances with separate conversation contexts, coordinated through code.

**Token use.** Anthropic's testing found that multi-agent implementations typically consumed 3-10x more tokens than single-agent approaches on equivalent tasks. It attributes the overhead to three sources: context duplicated across agents, coordination messages passed between agents, and results summarized for handoffs.

**Engineering burden.** Each agent added to a system is, in Anthropic's words, "another potential point of failure, another set of prompts to maintain, and another source of unexpected behavior."

**Observed failures.** Anthropic described two outcomes that it had seen among teams:

- Some built separate agents for planning, execution, review and iteration. They lost context at each handoff and spent more tokens coordinating than executing.
- Some invested months in elaborate multi-agent designs, then found that better prompting on a single agent gave equivalent results.

**State of practice.** At the time of publication, Anthropic said, multi-agent systems were often applied in situations where one agent would perform better. It qualified this by noting that the calculus continues to evolve as models improve.

**Recommendation.** Anthropic advises using multi-agent architectures only where they provide clear benefits that justify the added cost. It also points developers to managed infrastructure as an option: multiagent orchestration in Claude Managed Agents can handle this for them.